Elena set Claude Code to repeat `/clear` on a timer, hoping her session would reset itself. Nothing was cleared. She tried the same trick with `/verify` and it didn't run either.

This is expected behavior for `/loop`, the Claude Code command that re-runs a prompt on a schedule. When a loop fires, it only runs skills that Claude is allowed to invoke on its own. Four kinds of input reach Claude as plain text instead of executing:

- Built-in commands such as `/permissions`, `/model`, or `/clear`
- Skills marked `disable-model-invocation: true`, which includes the bundled `/verify` skill
- Skills withheld from Claude by a `skillOverrides` setting or a `Skill` deny rule
- MCP prompts such as `/mcp__github__list_prs`

Elena's `/clear` falls in the first group and `/verify` in the second, so neither executes from a loop.